**Retiring a memory store: what archiving changes and what stays available**

At the end of a project, a Claude Managed Agents memory store (public beta; a workspace-scoped set of text documents that persists across sessions) can be archived. Over raw HTTP, with the `agent-memory-2026-07-22` beta header, archiving is a `POST` to an action suffix:

```
POST /v1/memory_stores/{memory_store_id}/archive
```

There is no unarchive. Afterward the store cannot be updated or attached to new sessions, and its memories cannot be created or updated. Existing session attachments continue, but new memory writes are rejected. If the team needs a writable store again, `POST /v1/memory_stores` creates a new one.

Through the API, memories in the archived store can still be read and deleted, past versions can be redacted, and the store can be deleted. Listing memories uses:

```
GET /v1/memory_stores/{memory_store_id}/memories
```

`POST /v1/memory_stores/{memory_store_id}/memories/{memory_id}` is the route that targets a single memory.

A review of the current memories does not cover earlier text. `memories.retrieve` in the SDK always returns the current head, while previous states live in memory versions, the snapshots that build up for the lifetime of the parent memory. They are listed with `GET /v1/memory_stores/{memory_store_id}/memory_versions`.

Should an old version turn out to contain a leaked API key, redaction remains open. It follows the same suffix pattern as archiving:

```
POST /v1/memory_stores/{memory_store_id}/memory_versions/{version_id}/redact
```

The redacted version gains `redacted_at` and `redacted_by` and keeps `created_by`, so both the original actor and the redacting actor stay on record. For a leaked secret, delete the memory as well and redact every affected version. Credentials belong in vault `environment_variable` credentials and never in a memory store.

The CLI offers memory store commands as `ant beta:memory-stores ...`.